Marcus Dole has just pasted his agency's Claude for Government address into the **Bootstrap config URL** field of Claude Desktop's configuration window on a test Mac. The sign-in screen still offers only claude.ai, and he wonders what he skipped.

Two clicks remain: **Apply Changes**, then **Save & Restart**. After the app relaunches, the sign-in screen shows **Sign in with your organization** next to the claude.ai option, and Marcus chooses it. The app displays a pairing code and opens the sign-in page in his browser, where he signs in with agency credentials, confirms that the two codes match, and approves.

Back in Claude Desktop, he sees **Continue as** and the email address that signed in. He checks that the address is his own and then clicks **Continue**.